Fast mode on the Claude API raises output speed in exchange for a higher price. It is turned on with this setting on Claude Fable 5.2 or Claude Opus 5.5:

```
speed: "fast"
```

Output tokens per second rise by up to 2.5x, and tokens are billed at twice the standard prices. Changing the speed setting partway through a conversation misses the prompt cache.